# Decision Guide: Does the Zoho CRM Connector for Claude Fit Your Role?

The Claude marketplace listing for the Zoho CRM connector names three groups of users it considers ideal. Each group's stated goal can be matched to one or more of the connector's four capabilities.

**If you are on a sales team and want faster lookups and cleaner data,** start with the insights capability. Claude can query standard and custom modules with COQL, and those queries support filtering, sorting, grouping, and pagination. Claude can also explore modules and field schemas.

**If you work in sales operations and run bulk updates,** record management is the closest match. It covers creating, reading, updating, and deleting records in any module, running bulk operations, and working with related records, such as the contacts and deals under an account.

**If you are a CRM admin or developer configuring modules, fields, layouts, and automation,** two capabilities apply. Customization lets Claude create custom modules and fields, adjust field properties such as label and required status, and manage page layouts, which includes activating or deactivating them. Workflow automation lets Claude create, update, and list workflow rules, reorder their sequence, manage task actions, and review workflow configuration.

**One condition applies to all three groups.** Calls that Claude makes through the connector count toward your Zoho CRM API credits.